**Respond in channels (Claude Tag, Team plan): turning it off**

**Respond in channels** is the Team plan switch that controls whether Claude Tag, which runs `@Claude` in Slack, answers in the channels of connected workspaces. It sits at the top of the **General** tab on the **Slack** page, under **Claude's access > Channels > Slack**. While it is off, an @-mention in any channel gets the reply "Claude is disabled in this channel". The switch doesn't reach one-to-one direct messages from members who have connected a Claude account, and those keep working.